**An empty list doesn't always describe the Claude Tag change**

On a Claude Tag rule event, no listed methods normally means that the entry matches all of them. That reading isn't safe if the organization uses a customer-managed encryption key or couldn't be checked for one. The Activity Feed then strips the details of the change from credential and rule events, whatever was edited. IDs survive, so the affected credential or rule can still be identified, but fields such as `updated_fields`, `hosts`, and `methods` are blank. Claude Tag's API is in beta and limited to Claude Enterprise organizations.